While paging through a near-final draft, a supervising analyst found a heading stranded above a blank area and, later, one table sitting alone on a sheet. The initiating-coverage report template, from the equity-research plugin in Anthropic's `anthropics/financial-services` repository, treats both as orphaned sections and forbids them. A section header should never appear alone, and a single chart or table should never occupy its own page. The instruction is to always combine elements. The template's own example is not to put "Financial Snapshot" on page 6 by itself but to integrate it with surrounding content. The supervisor asked the author to join the stranded heading to its text and to move the lone table into the discussion it supported.